**Empty thinking blocks are valid conversation history (Claude API)**

An empty thinking block is a block of type `thinking` in a Claude API response that contains no reasoning text. The missing text does not make it invalid. What matters is the signature: a block that has one is valid. When the application sends the conversation back to Claude, the empty block is included in the same way as any other block from that response, with no special treatment.